**New to the Anthropic Go SDK. Should I feed the result of `anthropic.DefaultClientOptions()` into `NewClient` so I get the defaults?**

Don't. In Go SDK v2, which uses Claude API version `2026-10-21`, `anthropic.NewClient` applies `anthropic.DefaultClientOptions()` by itself, so the defaults are already in place.

Passing the result again has a side effect. Any credential those options find in the environment then counts as one you passed explicitly. A v2 client accepts only one passed credential, so adding your own `option.WithAPIKey` on top of an environment credential makes two, and every request from that client fails. Supply only your own options:

```go
client := anthropic.NewClient(option.WithAPIKey(apiKey))
```